**How the `installedUpdateEnforcementEnabled` restart counts time**

`installedUpdateEnforcementEnabled` turns on Claude Desktop's automatic restart into a newer installed version, in third-party (3P) deployments that set `disableAutoUpdates`. The waiting hours before that restart count only while the app is open and the computer is awake, and they start again from zero each time the app starts. The restart also waits while Claude is working on a task. One kind of task doesn't hold it back: a task on an SSH host that the app expects to pick up again afterward.